**Two teammates gave me different rollout steps for our corrected MCP tunnel ID in Claude Enterprise. One reruns setup and the other doesn't. Who's right?**

Either could be, because the steps depend on where the install's server certificate came from. If you supplied the server certificate yourself, the setup component doesn't run: you check the certificate against the correct domain and apply the change. If setup issues the server certificate, you remove the domain that setup stored and run setup again.

Find out which type your install uses, and follow only that set of steps. Whichever path you take, test the tunnel with a tool call afterward. On a research preview tunnel in claude.ai, both procedures apply only on release 3.0.0 or later.